**In code review, a teammate objected to my `interface ChatMessage { role: string; content: string }` for our Claude API calls. It seemed harmless. What should I be using?**

Your teammate has a point: use the types that ship with the Claude TypeScript SDK (`@anthropic-ai/sdk`) for all API data structures, and don't redefine equivalent interfaces. For the conversation history you send, that type is `Anthropic.MessageParam`. The SDK also provides `Anthropic.Message`, `Anthropic.Tool` and others.

```typescript
import Anthropic from "@anthropic-ai/sdk";

const messages: Anthropic.MessageParam[] = [
  { role: "user", content: "My name is Alice." },
];
```

Delete the custom `ChatMessage` interface and switch its uses to `Anthropic.MessageParam`. Do the same for any hand-written interfaces describing messages or tools.